**I dispatch a task in Claude Code's agent view and hit Enter on the row straight away. A teammate says that can kill the session. True?**

That was true before Claude Code v2.1.246. Agent view, the research-preview screen opened with `claude agents`, runs each background session in a worker process. On earlier versions, pressing `Enter` on a row while that process was still starting could stop the session with this message:

```
Session <id> was stopped while the respawn was in flight
```

Version 2.1.246 changed this. When you open a session you just dispatched and its worker is still starting, Claude Code waits for the process and then attaches you to the conversation. Your teammate's caution applies only to releases older than v2.1.246.